Between site visits, Lena, a construction foreman, checks her phone for a minute or two at a time. She needs a recap of her crew's Slack channel that she can skim quickly, and she needs to know who agreed to order the rebar.

Step five of the `summarize-channel` command covers both needs. The command belongs to the partner-built Slack plugin in Anthropic's GitHub repository anthropics/knowledge-work-plugins. It tells Claude to keep the summary scannable by using short bullet points grouped by topic. It also says to "Mention who said what when it's relevant (e.g., decisions, action items)." Attribution therefore depends on relevance, with decisions and action items given as the examples. In Lena's case, the rebar order is an action item, the kind of point where the summary would name the crew member who took it on.